Claude for Microsoft 365 runs inside four Microsoft apps: Excel, PowerPoint, Word, and Outlook. According to Anthropic, it can read formulas, build and update models, edit slides, write memos, and send briefs, and the user does not need to leave those apps to do so. Anthropic presents it as one of the ready-made apps for deploying Claude for Financial Services.